**"Formulas are written out, not implied"**

"Formulas are written out, not implied" is one of the rules for report specs, the saved report definitions in the report-builder skill of Anthropic's Small Business plugin. It requires each metric to state its calculation instead of relying on a label. The skill's illustration is labor cost: "labor percent" means nothing on its own, while "payroll expense divided by net revenue" can be checked.